Replies keep arriving, yet a tool call never completes: on self-hosted Claude Managed Agents with the development-only Docker Compose stack, that pattern appears when no worker is polling the environment. One cause is workers exiting because the Docker daemon's socket is unreachable. The cure is to give `CMA_DOCKER_SOCKET` in `.env` your daemon's socket path and rerun `docker compose up -d` from the Compose terminal. To see whether this happened, look for an exit message naming that variable in the log of the `sandbox` service:

```bash
docker compose logs sandbox
```